**A camera event arrives but no video frames follow (Zoom RTMS)**

An app built on Zoom RTMS can be told that a participant's camera is on and then receive no video from that person at all. The explanation, given in the RTMS troubleshooting guide of the partner-built Zoom plugin in Anthropic's knowledge-work-plugins repository, is that the notification only describes camera availability. Nothing in it redirects the data socket to the participant, so frames never start on their own. The events behind this behavior are `PARTICIPANT_VIDEO_ON` and its counterpart `PARTICIPANT_VIDEO_OFF`.